**Worked example: computing a hiring-screener score**

The hiring-screener skill in Anthropic's Small Business plugin applies one formula to every candidate:

```
weighted = sum(score ÷ 3 × weight) over scored criteria; dashes excluded from numerator and denominator; report as % of assessed weight.
```

A score is a number from 0 to 3 given to one criterion. A weight is that criterion's share of the 100 points divided among the should-have criteria, the ones that set the ranking, and no criterion may hold more than 40. Under the formula, a 3 earns the full weight, a 2 earns two-thirds, a 1 earns one-third and a 0 earns nothing. A dash (—) marks a criterion that cannot be assessed from what the candidate submitted. It is not a zero: it earns no points, and its weight also drops out of the total the candidate is measured against.

The skill illustrates this with a candidate who scores 3 on rooftop work (weight 35), 3 on diagnostics (25) and 2 on customer contact (20), with dashes on work orders (15) and controls (5).

```
35 × 3/3  = 35.0
25 × 3/3  = 25.0
20 × 2/3  = 13.3
                    73.3 points earned
Assessed weight     80  (100 less the 20 behind the two dashes)
Reported score      73.3 ÷ 80 = 92
```

Because the two dashes are removed from both sides, the denominator is 80 and the missing facts do not act like zeros. The dashes instead route the candidate to the "cannot assess" band and generate questions, not a rejection.

The skill instructs Claude always to show the assessed weight beside the score. A 92 on 80 assessed weight describes a very different candidate from a 92 on 100, and that gap is exactly the set of questions worth asking.